**Data modeling note: a table for stored Claude rate limits**

We snapshot Rate Limits API responses from two Claude Console organizations and their workspaces into one table. These are the columns and the reasons behind them.

| Column | Filled from | Role |
|---|---|---|
| organization, workspace | our own records | part of the key |
| group | `group.id` | part of the key |
| limiter | `type` in each `limits` item | part of the key |
| amount | `value` in each `limits` item | data |
| origin | `source.type` (workspace rows only) | data |
| label | `group.display_name` | nullable, for display |

**Key choice.** A rate limit group is a set of limits that several model versions share, or that applies to a resource such as the Message Batches API. Its `group.id` is opaque, begins with `rlg_`, never changes, and is the same in every organization and on every workspace override, so rows join cleanly across both organizations.

**Rejected keys.** An entry's top-level `id` varies from one organization to the next. The `models` list shifts when Anthropic reassigns a model to another group. A `display_name` such as `Claude Sonnet 4.x` might change, and only `model_group` entries have one, hence the nullable column.

**Row granularity.** Since `limits` is a list of `{type, value}` pairs, one entry becomes several rows, for example `requests_per_minute`, `input_tokens_per_minute` and `output_tokens_per_minute`.

**Origin.** The workspace endpoint marks each limit with `{"type": "workspace"}` for a stored override or `{"type": "organization"}` for an inherited value. It returns overrides alone by default, which would make the column constant, so the loader passes `include_inherited=true`.